**Q: I just installed the ip-legal plugin from claude-for-legal. Can I draft a DMCA notice right away, or is there setup first?**

Setup comes first. The first instruction in the `/ip-legal:takedown` skill, from Anthropic's anthropics/claude-for-legal repository, is for Claude to load your practice profile, a file that the plugin's cold-start interview writes:

```
~/.claude/plugins/config/claude-for-legal/ip-legal/CLAUDE.md
```

If the file does not exist, or if it still contains `[PLACEHOLDER]` markers, Claude is told to stop and say: "This plugin needs setup before it can give you useful output. Run `/ip-legal:cold-start-interview` — the takedown skill depends on your approval matrix and practice profile." A profile with leftover placeholders therefore blocks the skill just as a missing file does.